Developers looking for Zoom's own Video SDK sample code can pick a repository under github.com/zoom by need. Web work has `videosdk-web-sample` and, for NPM, `videosdk-web`. Auth has `videosdk-auth-endpoint-sample`. The pre-built UI Toolkit has `videosdk-zoom-ui-toolkit-web` and `videosdk-zoom-ui-toolkit-react-sample`. For Next.js there is `videosdk-nextjs-quickstart`, for telehealth `VideoSDK-Web-Telehealth`, and for Linux `videosdk-linux-raw-recording-sample`. These eight official repositories are listed in `build-zoom-video-sdk-app`, the Video SDK skill of the Zoom plugin in anthropics/knowledge-work-plugins.